**One of my folders is named `Finance (2024)`. Do I have to escape the parentheses when I write a Claude Code permission rule for it?**

No escaping is needed. Claude Code interprets the path inside a `Read` or `Edit` permission rule as a gitignore pattern, and parentheses in that path are matched literally. This rule covers the folder exactly as it is spelled:

```text
Edit(./Finance (2024)/**)
```

Because the path is a gitignore pattern, be careful with allow rules. When the path in an allow rule can't be used as a gitignore pattern, the rule approves nothing at all. If an allow rule seems to have no effect, check that its path is a usable gitignore pattern.